"How Anthropic's sales team run their week with Cowork," an on-demand webinar from Anthropic, lists "How to stay in control" among its topics. For Claude Cowork sales workflows, the webinar presents control as plain-language prompts and human approval on every send. Salesforce and the team's data warehouse remain the system of record.